**Typical method weights in the initiating-coverage skill**

The initiating-coverage skill in the equity-research plugin of Anthropic's anthropics/financial-services repository has a valuation-methodologies reference that gives typical weights for combining three valuation methods. Discounted cash flow (DCF) gets 40-60%, since it captures fundamental value, though it assumes the projections are accurate. Trading comps, which value a company against similar public companies, get 25-40% and reflect current market sentiment. Precedent transactions, based on prices paid in M&A deals, get 15-25%, and the reference describes them as less relevant unless M&A is likely.